**My Managed Agents research agent pulls in huge pages and they crowd its context. Can I limit that on both web tools?**

There is a cap for `web_fetch` only. In Claude Managed Agents, `max_content_tokens` goes on the `web_fetch` entry of the agent toolset's `configs` and limits how much fetched page content enters the context. It does not apply to `web_search`. The value has to be a positive integer, so zero and negative numbers are not valid.

With the Python SDK:

```python
from anthropic import Anthropic

client = Anthropic()

agent = client.beta.agents.create(
    name="Research Agent",
    model="claude-opus-5-6",
    tools=[
        {
            "type": "agent_toolset_20260401",
            "configs": [{"name": "web_fetch", "max_content_tokens": 50_000}],
        }
    ],
)
```

Java and PHP spell the field `maxContentTokens`; C# and Go spell it `MaxContentTokens`.